**The tool that can't be restricted yet**

Kofi, a sales operations lead who helps administer Claude, wants only account executives to use a particular connector. He tries to handle it through a custom role, but nobody at his company has set that connector up for the organization.

In Claude Enterprise, connector permissions in custom roles apply only to connectors that meet two conditions. An Owner or Primary Owner must already have added the connector under Organization settings > Connectors, and it must have been connected with admin credentials.

Kofi's first move is to ask an Owner or Primary Owner to do both. After that, the connector falls within what role permissions can govern. The same visit is a good time to review the organization-wide tool policy, since role grants can narrow access within that policy but can't extend beyond it.